When a resume attempt fails although no value in the request was edited, the serialization path is worth inspecting. A JSON library or a database between the first Claude API request and the resuming one may have reordered keys. Inside `output_config` and `tools`, the order has to match the earlier request under the Resumable Messages beta. A mismatch there can lead to the error `resumption_request_changed`.